**Q: What does the `search` skill in Anthropic's enterprise-search plugin actually do?**

It lets one question cover every tool you have connected. The skill is defined in `enterprise-search/skills/search/SKILL.md` in the GitHub repository anthropics/knowledge-work-plugins, and it searches across all connected MCP sources (the chat, email, storage and other tools added in your MCP settings) in a single query. Its instructions give Claude three jobs: decompose the user's question, run parallel searches, and synthesize the results. The skill takes the query itself as its argument, as its frontmatter shows:

```
name: search
argument-hint: "<query>"
```

The plugin is primarily designed for Cowork, Anthropic's agentic desktop application, and it also works in Claude Code.